**Why CORS (this browser) is the ground truth**

**CORS (this browser)** is the browser probe in the MCP Inspector web client's Server Card hosting checks, a real `fetch` from the Inspector page, and it is the ground truth because only a browser enforces CORS. It runs alongside probes from the Inspector's backend. Those backend probes can read every header, so they can say exactly what the host is missing. A Server Card is the static JSON description of a remote MCP server, and the web client has checked card hosting since version 2.21.0.